**Decision guide: which Zoom Reports API call fits the question**

For past Meeting SDK usage, the partner-built Zoom plugin's "Minutes Calculation for Billing" guide (in anthropics/knowledge-work-plugins) provides three sample functions built on the Zoom Reports API. All three send an `Authorization` header with a Bearer access token. The right one depends on whether the question concerns a meeting, a month or a user.

**Who attended one meeting, and for how long?** Use `getMeetingUsage(meetingId)`. It fetches `https://api.zoom.us/v2/report/meetings/{id}` and `https://api.zoom.us/v2/report/meetings/{id}/participants` at the same time with `Promise.all`, requesting participants with `page_size: 300`. The result includes the topic, start time, end time, `hostMinutes`, a rounded `totalParticipantMinutes`, `participantCount`, and a list giving each attendee's name, email (from `user_email`) and duration in minutes.

**What did a whole month add up to?** Use `getDailyUsageSummary(year, month)`. It calls `GET https://api.zoom.us/v2/report/daily` with `year` and `month` as parameters and aggregates the `dates` array, returning the totals together with the daily breakdown:

```javascript
const summary = response.data.dates.reduce((acc, day) => {
  acc.totalMeetings += day.meetings;
  acc.totalMinutes += day.meeting_minutes;
  acc.totalParticipants += day.participants;
  return acc;
}, { totalMeetings: 0, totalMinutes: 0, totalParticipants: 0 });
```

**How much did one user account for over a date range?** Use `getUserMeetingReport(userId, from, to)`. It requests `GET https://api.zoom.us/v2/report/users/{userId}/meetings` with `from`, `to` and `page_size: 300`, adds each meeting's `duration` into `totalHostMinutes`, and gives the count of meetings as `totalMeetings`.